Five requirements apply equally to the skills shipped in Anthropic's Small Business plugin and to those an owner has built. Numbers are never invented, and absent data is reported as missing. Consequential actions sit behind approval gates. A missing connector is met with a real fallback. The description, written in third person, covers what the skill does and when it should trigger. Finally, the skill's name matches its folder, lowercase and hyphenated. The plugin's `build-agent` skill lists these as conditions for every new skill it writes.